**Briefing: Reading the `plain-language-letters` Redirect File**

The file `legal-clinic/skills/plain-language-letters/SKILL.md` in Anthropic's claude-for-legal GitHub repository belongs to Claude for Law School Clinics, a plugin for supervised student legal clinics. The file is a redirect for a deprecated skill. Its frontmatter, the metadata block at the top of the file, reads:

```yaml
---
name: plain-language-letters
description: >
  Reference: DEPRECATED — use `/client-letter` for routine correspondence or
  `/status client` for substantive updates. Split into two more focused skills
  during the v2 rebuild. Kept as a redirect for migration.
user-invocable: false
---
```

**Status.** The description gives both the history and the reason the file still exists. The v2 rebuild divided the skill into two narrower ones, and the old entry was kept to redirect people during migration. The last field marks the skill `user-invocable: false`.

**Replacements.** Substantive client status updates are now handled by the client-facing mode of the skill in `skills/status/`, called with `/status client`. Routine correspondence is handled through `/client-letter`.

**Writing standards.** Plain language is still applied after the deprecation. `/client-letter` and `/status client` both follow the plain-language standards in CLAUDE.md, namely reading level and no jargon.

**Where to read further.** The redirect names the two successors and points to their own SKILL.md files for the full workflows.